**The `strict` flag in a Claude API tool definition**

Setting `strict` to `true` in a tool definition turns on strict tool use. Each tool call that Claude completes then matches the tool's `input_schema`, the JSON Schema object describing its parameters. The flag is part of the tool definition in the `tools` parameter of a Messages API request.

```json
{
  "name": "get_stock_price",
  "description": "Retrieves the current stock price for a given ticker symbol.",
  "strict": true,
  "input_schema": {
    "type": "object",
    "properties": {
      "ticker": { "type": "string", "description": "The stock ticker symbol, e.g. AAPL for Apple Inc." }
    },
    "required": ["ticker"],
    "additionalProperties": false
  }
}
```